**Decision guide: choosing a Google Cloud platform for Claude fast mode**

Claude is offered on Google Cloud in two forms: Claude Models on Google Cloud (Anthropic managed) and Claude Models on Google Cloud (Google managed). Both support fast mode, the premium-priced option that raises output tokens per second, but they cover different models and APIs. The following questions narrow the choice.

*Does the project need fast mode in Managed Agents?* Pick the Anthropic managed platform. It offers fast mode in Managed Agents for Claude Opus 5.6 and Claude Opus 5.5. The Google managed platform lists fast mode for the Messages API only.

*Is the model Claude Opus 5.5?* Of the two Google Cloud options, only Anthropic managed lists it. The Google managed fast mode list has three entries, and Claude Opus 5.5 is not among them.

*Is the model Claude Fable 5.2 or Claude Mythos 5.2?* Either platform works through the Messages API. Neither model is listed for fast mode in Managed Agents on Google Cloud.

*Is the model Claude Opus 5.6?* Messages API requests can run fast on both platforms. Google Cloud is also the only place where this model has fast mode, because neither the Claude API nor Microsoft Foundry lists it.

*Is a beta header needed?* Not for these four models. A beta header gives access to experimental features before they join the standard API, and the `fast-mode-2026-02-01` header is required only for Messages API requests to Claude Opus 5. Claude Fable 5.2, Claude Mythos 5.2, Claude Opus 5.6 and Claude Opus 5.5 need no header, so setting `speed: "fast"` is the way to opt in.